An accountant exported October's Claude costs on November 1, reran the export four days later and found slightly different figures. Changes like this are expected in the legacy Claude Enterprise cost report, `GET /v1/organizations/analytics/cost_report`. Data is typically refreshed every 4 hours, and values can be revised as late events arrive and reconciliation runs.

Revisions can continue until about 7 days after the end of the calendar month in which the usage falls. The window is measured from the end of the month, not from the day of usage, so values for October 1 can change until about November 7. The accountant should treat the early export as provisional and pull October again after about November 7.

The report is available on a Claude Enterprise plan with an API key that has the `read:analytics` scope. New integrations use `GET /v1/organizations/analytics/cost`.